# Who is the user in a Claude Desktop on 3P telemetry record?

**Which attributes identify the user?**
Claude Desktop on third-party (3P) puts two resource attributes on every record that it sends to your OpenTelemetry collector on the streams from the Claude tab, Code sessions, and the app. `process.owner` holds the operating-system login name. `enduser.id` holds the signed-in user's identity, matching what the account menu shows.

**Does Anthropic receive them?**
No. Both attributes are attached only to the OpenTelemetry export, and the Anthropic-bound telemetry does not carry them.

**What value does `enduser.id` take?**
The sign-in decides it:

- With a sign-in that carries identity claims, such as Workforce Identity Federation or Google sign-in on Google Cloud's Agent Platform, the value comes from the provider's claims and is normally the user's email address.
- With no identity claims, on a device managed from the Enterprise Admin Console, it is the email address of the user's Claude account.
- With no identity claims, on any other device, it is the operating-system login name.

Methods without identity claims include a static key, a credential helper, an application default credentials file, in-app AWS sign-in, and a named AWS profile.

**Can I remove the identity?**
Setting `endUserAttribution` to `false` takes the `enduser.id` identity out of the export and out of the app as well. That key has no control over `process.owner`, which is always present.

**Can I replace the values?**
Yes, with static values in `otlpResourceAttributes`. A static `process.owner` replaces the login name. A static `enduser.id` wins over the signed-in identity, and it is sent even when `endUserAttribution` is `false`.